Claude API code may carry beta headers such as `interleaved-thinking-2025-05-14`, `effort-2025-11-24` or `fine-grained-tool-streaming-2025-05-14` that a newer target model has no need for. A migration deletes those and returns the call from the beta method, `client.beta.messages.create()`, to the regular one, `client.messages.create()`. The regular method is spelled `client.Messages.New()` in Go, `client.messages().create()` in Java, `client.Messages.Create()` in C# and `$client->messages->create()` in PHP. This beta header cleanup is done by the `claude-api` skill's `/claude-api migrate` subcommand.